**The 10-minute wait after the first new object**

Watch `slab/` or `safeguards-data/slab/` in your bucket after turning on Enterprise Frontier Safeguards (beta) for a Claude Platform workspace. Until 10 minutes have passed since the first new object landed there, limit traffic to test requests free of sensitive data. Before the bucket selection takes effect, Anthropic-managed storage might receive the encrypted prompts, responses and model reasoning known as Sealed Safety Data. Neither a new workspace nor an organization's Legacy Zero Data Retention (ZDR) arrangement prevents this. The risk excludes an existing **Legacy ZDR** workspace that receives its first bucket as the feature is turned on.